A game studio wants its build-fixing agent to execute commands on the studio's own build machines. A developer has begun writing a small daemon in Go that picks up each new session and carries out whatever tool calls the agent makes.

That daemon already exists for Claude Managed Agents in the form of prebuilt self-hosted workers. A worker claims sessions from a self-hosted environment and runs their tool calls. The workers belong to the self-hosted sandboxes feature, in which tool calls run on your infrastructure while Claude runs on Anthropic's side.

Prebuilt workers are available in four places: the `ant` CLI, the Python SDK, the TypeScript SDK and the Go SDK. The studio's developer can take the worker from the Go SDK in place of the home-made daemon, or use the one in the `ant` CLI.